`workers_polling` is the field in a self-hosted Claude Managed Agents (beta) environment's queue statistics that counts workers that polled in the last 30 seconds. When it stays at 0, check whichever cases apply. For a worker that uses an environment key, confirm that `ANTHROPIC_ENVIRONMENT_KEY` and `ANTHROPIC_ENVIRONMENT_ID` are both set on the worker host. For a worker you wrote yourself, confirm that its polling requests carry the `Anthropic-Worker-ID` header, since only workers sending it are counted.